Creating the anthropics/commerce-agents merchant agent on Managed Agents takes two exported variables and a flag. These commands upload the five skills, create the agent and print the new agent's id:

```bash
export ANTHROPIC_API_KEY=<API_KEY>
export MERCHANT_MCP_URL=https://<YOUR_HOST>/mcp
scripts/deploy_managed_agent.sh merchant-agent/managed-agents/merchant-agent --live
```

Without `--live`, the same command performs its default dry run and prints the `/v1/agents` body for inspection. The manifest is resolved by `commerce_common.manifest`, which `scripts/deploy_managed_agent.sh` uses.